# Design note: plugin and extension policy keys in Claude Desktop

**Scope.** This note covers the managed keys for plugins and desktop extensions that changed in Claude Desktop v1.40609.0 (2026-08-27). Deprecated forms had a cut-off of October 7, 2026, 12:00 PM Pacific Time.

**Tool permissions use the array form.** `orgPluginSettings` sets permissions on MCP tools that plugins deliver. The release published it as an array and deprecated the `{ "mcpServers": {…} }` record:

```json
"orgPluginSettings": [
  {
    "serverName": "<string>",
    "tools": [{ "toolName": "<string>", "permission": "ask" }]
  }
]
```

Each form has a failure case. After the cut-off the record is rejected, and every plugin-delivered MCP tool is blocked until the value is rewritten. The array is read by desktop 1.15200.0 and later, whereas older desktops ignore it and enforce no tool locks. Devices below 1.15200.0 therefore need attention when the array is deployed.

**Permission value.** The example uses `ask` because `ask-session` was deprecated in `orgPluginSettings[].tools[].permission`, `builtinToolPolicy` and `managedMcpServers[].toolPolicy`. After the cut-off it counts as unrecognized, with a different result in each place. A plugin-delivered tool becomes `blocked`, a built-in tool becomes `ask`, and a managed server's entry is invalid.

**Marketplaces.** `allowedPluginMarketplaces` stopped being marked Beta in this release.

**Extensions.** Policies should name `isDesktopExtensionEnabled` and `isDesktopExtensionSignatureRequired`. Their predecessors, `isDxtEnabled` and `isDxtSignatureRequired`, cannot be read after the cut-off. Until the names are updated, extensions are disabled or only signed extensions load.